A gym chain runs an agent that reorganises class schedules, sometimes with a manager watching and sometimes overnight from cron. To keep night runs moving, the developer considers saying yes to every permission request.

With Claude Managed Agents, the allow-or-deny decision for a paused tool call comes from logic the developer writes, which asks a person or applies its own rule. An unattended run should answer `deny`, and no run should answer `allow` to every paused call. In the PHP SDK (1.0.0 or later, beta namespace):

```php
use Anthropic\Beta\Sessions\Events\ManagedAgentsUserToolConfirmationEventParams;

function approve($event): bool {
    if (getenv('UNATTENDED')) {
        return false;
    }
    return readline("Allow {$event->id}? ") === 'y';
}

$client->beta->sessions->events->send(
    $session->id,
    events: [
        ManagedAgentsUserToolConfirmationEventParams::with(
            result: approve($event) ? 'allow' : 'deny',
            toolUseID: $event->id,
        ),
    ],
);
```

The `approve()` function and the `UNATTENDED` variable belong to the application, and `$event` is the paused tool-use event.